# Questions about your own server certificate on an MCP tunnel

These answers cover MCP tunnels in Claude Enterprise where an install of the tunnel stack serves a certificate that you supply. That server certificate is `tls.crt`, and `ca.crt` is the certificate of the certificate authority (CA) that signed it.

**We deploy with Helm. Do we use the Helm fingerprint command?**
No. With your own server certificate, one command serves every deployment type on release 3.0.0 or later. Run it from the directory where `ca.crt` is stored:

```bash
openssl x509 -in ca.crt -noout -fingerprint -sha256 | cut -d= -f2 | tr -d : | tr A-F a-f
```

**We have more than one CA. Which `ca.crt` goes in?**
Pick the one whose CA signed the `tls.crt` that this install has deployed. Your most recently created CA might not be that one, so check the signer instead of assuming that the newest file is right.

**What happens if we fingerprint the wrong file?**
You could conclude that the install's real CA is unused and ask an Owner (Owner or Primary Owner) to revoke it. Revocation takes effect at once: every install still relying on that CA begins failing requests immediately.

**How do we recover from that?**
Two fixes exist. An Owner can add the CA again, or you can replace the CA on the affected install. Requests fail until one of them happens.

**One install is on a release earlier than 3.0.0. Does the command apply?**
For that install, the fingerprint comes from your Anthropic account team. Ask them for it, and hold off on revoking any certificate until they have provided it.